**Measuring campaigns with the Campaign Monitor plugin for Claude**

Campaign Monitor is a marketing platform used to create, send and measure campaigns. It is listed as a plugin in the Claude marketplace, and its listing says that a connected user can check performance, understand an audience and draft the next campaign, all in plain language. Two of its functions concern campaigns that have already gone out.

The first is reporting. For any sent campaign, the plugin returns opens, clicks, bounces and unsubscribes, together with the content that went out and a screenshot of it. A request such as "Summarise my last four campaigns and tell me what's working" draws on this function.

Diagnosis is the second. When a marketer writes "Click through has been dropping. What's driving it?", the plugin compares campaigns over time and explains the pattern. That explanation uses three kinds of evidence: subject lines, send dates and content. Reporting shows how a campaign performed, and comparison looks for the reason that results moved.

Agencies are not limited to one client at a time. An agency can put a single question to every client account that it manages.

One limit shapes how the figures can be read. The Campaign Monitor connector can't see personal information about individual subscribers, such as names, email addresses or who opened what. A report can therefore state the opens for a campaign, but it can't identify the people who opened it.